# Troubleshooting: an External Storage delete is refused

**Applies to:** the Claude Platform Admin API with Enterprise Frontier Safeguards (EFS, beta) and a customer-owned Amazon S3 bucket. An External Storage is the record Anthropic keeps of that bucket.

**Start with the bucket's status.** A delete goes through at once for `pending_configuration` or `available`. The causes below cover refusals.

**The status is `active`.** A workspace is set to use the bucket, and Anthropic refuses the delete. Detach the bucket from each workspace first.

**Your organization's policy lists the bucket.** The refusal continues until you take the bucket out of the policy.

**The status is `draining`, and the response is a 400 with `external_storage_in_use`.** The first delete call on a draining bucket returns this error. Get the External Storage and read `status.removal_started`:

- When it is `false`, follow the instructions in the error's message.
- When it is `true`, removal is under way and can't be undone. Repeat the delete every few minutes until one succeeds. That can take about 30 minutes. Contact your Anthropic account team if the refusals go on after an hour.

**The response is a 503.** Nothing changed. Send the request again later.

**You can't delete it at all.** On Claude Platform on AWS, deletion isn't possible after a workspace has used the bucket. On Claude Platform, an S3 destination can be deleted only if Anthropic's records show that your organization uses Claude for internal tools alone. In these cases, talk to your Anthropic account team before you remove Anthropic's access.

**While you work through any of these causes,** leave the bucket and Anthropic's access to it in place. Both have to stay until the delete finishes.